**Remove this scope**

**Remove this scope** is the Claude Tag option that deletes a single Slack channel's data recorded so far: its sessions and transcripts, memory, routines, and published artifacts. An Owner opens the channel from the **Channels** tab under **Claude's access** in the Claude Tag admin settings and selects it from the page's **⋯** menu, if the menu lists it. The Slack channel is unchanged, and Claude stays in it. To stop Claude there as well, run `/remove @Claude` first.